**`chat:clearInput` and `chat:clearScreen` in Claude Code**

`chat:clearInput` is a Claude Code action in the `Chat` keybinding context, bound to Ctrl+L by default. Despite its name, it does not erase the input: it forces a full screen redraw and preserves both the input and the conversation. `chat:clearScreen`, bound to Cmd+K, is the same as `chat:clearInput`.